Where does the classification end up after a structured outputs call in Python? Structured outputs makes Claude's reply match a JSON schema, and the Claude API's Python SDK hands back the result in parsed form, provided the request went through `client.messages.parse()` with a Pydantic model given as `output_format`.

```python
from pydantic import BaseModel

client = Anthropic()


class Classification(BaseModel):
    category: str
    confidence: float
    tags: list[str]
    sentiment: str


feedback_text = "Lovely colors, but the sizes run small."
response = client.messages.parse(
    model="claude-opus-5-6",
    max_tokens=1024,
    output_format=Classification,
    messages=[{"role": "user", "content": f"Classify this feedback: {feedback_text}"}],
)

result = response.parsed_output
```

The place to read it is `response.parsed_output`.